To ground its commands in a particular clinic's own materials, the legal-clinic plugin (Claude for Law School Clinics, in anthropics/claude-for-legal) collects documents from the supervising professor during setup. It wants the handbook or procedures doc that students get on day one, any filing guides and local court rules, and the intake form, plus a scrubbed sample case file where one exists. A professor supplies as many of these as are available. This 3-4 minute request is Part 4, "Seed documents", of the `cold-start-interview` skill, which is started with:

```
/legal-clinic:cold-start-interview
```